**Q: Can a prompt-submit hook see the screenshots or documents a user attached? TypeScript Agent SDK.**

It can from version 0.3.348. That release of the Claude Agent SDK for TypeScript added `attachments` to `UserPromptSubmitHookInput`, the input type for hooks that handle a submitted user prompt. The `attachments` field holds the images and documents that were sent with the prompt.

Each image comes with a file path, which tells your hook where the image file is. The file path was specified for images, so do not write the hook on the assumption that documents carry one too.